**Git over SSH to Azure DevOps and AWS CodeCommit in Claude Desktop**

Git over SSH will stop working with Azure DevOps and AWS CodeCommit when Claude runs `git` in Claude Desktop chats and tasks. This is part of the security change announced by the notice "Claude may stop connecting to some older servers", and it concerns Claude for Government and Claude Desktop on third-party (3P). Administrators should be ready by January 4, 2027, a date that replaces any other one in the notice or the changelog. Hosts for SSH remote sessions have a separate notice with different requirements and dates.